**Q: I'm new to school IT. Our student records live in several programs that don't talk to each other. What does Panorama do with data like that?**

Panorama, a K-12 education company, brings that kind of data together. According to Anthropic's case study on the company, Panorama uses Claude in Amazon Bedrock to integrate data from multiple disconnected school systems into unified student profiles. A unified profile combines information about one student that was previously held in separate systems. The case study lists a second result alongside the integration: Panorama delivers secure processing that protects sensitive student information.